A developer at a film production company assumes that locking Claude's configuration guarantees a Slack workspace can't be cut off. A colleague retiring old apps then proposes removing Claude's app from a workspace used by the editing crew.

Claude Tag read-only mode guards only one of the two routes. While the mode is on, disconnecting a Slack workspace or Enterprise Grid in claude.ai is refused, for organization owners as well. Uninstalling Claude's Slack app, however, is allowed. That uninstall can disconnect the workspace and delete the workspace's data.

The developer should stop the cleanup before it happens if the crew still needs Claude, because read-only mode won't refuse it. The mode goes with the Claude Tag API, which is in beta and available to Claude Enterprise organizations only.